Your product's name may be the context a new user is missing if they arrived through a plugin (a bundle of connectors and tools) that you didn't publish. When you choose to show your site ahead of Claude's approval page rather than redirecting straight there, name the product on the page and give it one button with an allowed phrase. That page is the optional Continue with Claude page in connector sign-up with Claude, which is in beta.